WorkOS has its own **ID token signing algorithm** setting, located in an OIDC connection's **Advanced settings**. Setting it to ES256 lets the connection accept ES256-signed ID tokens from Sign in with Claude (beta). This WorkOS setting controls what WorkOS accepts, and it does not alter how Anthropic signs the tokens.